`created_at.gte: Input should be a valid datetime or date, invalid character in year` is a 400 `invalid_request_error` from the Claude Platform Compliance API. It illustrates what happens when a `created_at.*` or `updated_at.*` value cannot be parsed as a date or timestamp. The list of local sessions (those run on users' machines) also rejects a timestamp that has no offset, with `created_at.gte: Input should have timezone info`. Send RFC 3339 timestamps with an explicit UTC offset, such as `2024-03-01T00:00:00Z` or `2024-03-01T00:00:00+00:00`.